Weeks into a marathon training plan, a running coach app's chat history has grown long, so the developer asks Claude to boil it down and carries on from the result. The code adds the beta only in the function that requests the summary and leaves it out of ordinary turns. That is a mistake with compaction on demand, a beta on Amazon Bedrock's `bedrock-runtime` endpoint.

A summary request produces a response holding one `compaction` content block. The `compact-2026-09-04` beta goes with that first request, and it must be sent in the same way on every later request that includes the block. In practice, the app's normal chat function has to send it too whenever the history contains that block.

Compaction on demand is called through the InvokeModel API, not the Converse API, and works only on supported models.